A contract that says only "agrees to assign" promises an IP assignment without making one, and a second document can be needed to perfect the assignment. Present-tense phrasing is what the reviewer should find instead: "hereby assigns", or the longer "hereby irrevocably assigns and agrees to assign". This distinction is drawn by the `ip-clause-review` skill, which Anthropic ships in the `ip-legal` plugin of claude-for-legal, as part of its assignment gap check.